**One miss does not end summarization**

A chat application asks Claude for a summary, keeps answering the user, and later receives a response that has no compaction block in it. Further attempts remain possible. The arrival of that response means nothing is outstanding any longer, the full history is still intact, and the application can send a fresh compaction request. This is how a failed attempt plays out in background compaction (async compaction), a beta feature of the Messages API on select models.